"Should I drop the filter, or is that a waste of time?" a contractor asks after his report on switched-off integrations comes back with a 400. His tooling keeps only the error code and discards the rest of the body.

The answer was in the part he discarded. His report calls List Connectors in the Claude API (`GET /v1/organizations/connectors`), which lists the remote MCP servers an organization has added, with the `enabled` filter. The code `too_many_connectors` covers two cases: more connectors than the endpoint can list, or, with `enabled`, more connector tool restrictions than it can filter by. Retrying will not help in either case, and the error's message says whether listing without `enabled` will. He prints the message before deciding.

The endpoint is in beta, needs `anthropic-beta: ce-connectors-2026-09-16`, and works for Claude Enterprise organizations only, not Claude Platform (Claude Console) organizations or those with HIPAA readiness enabled.